**Recognising Zoom IQ scopes and their deprecated APIs**

Paired entries such as Get conversation scorecards and Get conversation scorecards [Deprecated] are common in one group of the classic OAuth scopes reference that ships with the partner-built Zoom plugin for Claude. That group is Zoom IQ, whose permissions address account settings, coaching, comments and conversations, among others. Its scope names begin with `iq_`, for example `iq_account`, `iq_coaching`, `iq_comment` and `iq_conversation`.